A museum's exhibit guide generator stays on `xhigh` effort because Claude Fable 5.1 measurably wrote better multi-section guides there. Curators dislike the wait.

At `xhigh` or `max`, appending this note to the end of the user message makes Claude Fable 5.1's thinking much shorter on prose and code requests. Replace `[max_tokens]` with the request's actual `max_tokens` value, for example 64,000.

```text
Everything produced in one reply, including any reasoning or drafting done before the reply, counts toward a single limit of about [max_tokens] tokens. If that limit is reached before the reply is finished, the person receives a cut-off response and has to start over. Composing an entire output or deliverable in full as reasoning and then again as a reply would double the length of the turn without improving the result, so don't do that.

Instead, when the person has asked for a long or effort-intensive deliverable such as a multi-section document, a large table or dataset, or a complete code file, spend extra effort on understanding the request, checking the inputs the answer depends on, settling the structure and other difficult decisions, and otherwise using the reasoning space to reason and the output space to write an output. Usually it is not needed to draft an output multiple times.
```

The note presents one limit shared by reasoning and reply, and steers reasoning toward the request, the inputs and the structure instead of a full first draft. `max_tokens` itself should still leave room for both thinking and reply.